`syntaxHighlightingDisabled` is a Boolean Claude Code setting that switches off the built-in highlighter. Its default is `false`, which means Claude Code colors code by language in the diffs, code blocks, and file previews it displays in the terminal. A value of `true` renders all three as plain text. Typical reasons to set it are colors that clash with the terminal theme or that slow a screen reader. The key is valid in user, project, local, and managed settings files.

```json
{
  "syntaxHighlightingDisabled": true
}
```